**Q: XML tags are only for giant prompts, right? Mine just has four short values in it, so I figured they'd do nothing.**

They can help small prompts too. XML tags are most useful when you give Claude large amounts of context or data, but they can still improve clarity when the inserted content is modest. Take a prompt that generates meal plans from an athlete's height, weight, goal and dietary restrictions. That is only four values, yet grouping them between `<athlete_information>` and `</athlete_information>` keeps them together as one unit. The tag also tells Claude explicitly that those values are external input about the athlete and not part of your instructions.